Reply text, tool names and error descriptions are three things worth showing while a Claude Managed Agents session streams to a PHP client (`$client->beta` namespace), and no single field covers them all. For the reply, walk `$event->content` on `agent.message` and take `$block->text` where `$block->type === 'text'`. For the tool being called, use `$event->name` on `agent.tool_use`. For a failure, use `$event->error?->message` on `session.error`, substituting something like `'unknown'` when it is null.